Migrating a project to Claude Sonnet 5.6, checking what the move would break, revising prompts, and starting a fresh app are four jobs that can be handed to Claude in ordinary words. For prompts limited to confirmed fixes, and for a new app, the requests look like this:

```text
/claude-api update this project’s prompts for claude-sonnet-5-6. Only fix behavior that I confirm.
```

```text
/claude-api build a small app that uses claude-sonnet-5-6
```

All four jobs begin with the same command, `/claude-api`.